**Worked example: reading a member's departure in the Claude Compliance API**

Suppose a member removes themselves from an organization while two projects and one skill they shared are still shared. One of the projects is shared with two audiences; the other project and the skill have one audience each. What does `GET /v1/compliance/activities` show?

The departure itself appears as `org_user_left`, the activity for a user who removed themselves. Its optional `previous_role` field holds the role the member had before leaving, such as "user" or "admin".

If the shares were kept, the feed also has an `org_user_shares_retained` activity. That type covers members who left and members who were removed, whenever projects, skills, plugins or chats they had shared were still shared and those shares were kept. `user_id` is the member's tagged ID. For this example the numbers are:

```json
{
  "type": "org_user_shares_retained",
  "resource_count": 3,
  "share_count": 4,
  "truncated": false
}
```

`resource_count` is 3 because it counts distinct resources. `share_count` is 4 because it counts one share per audience. The two project IDs would be in `claude_project_ids` and the skill ID in `skill_ids`; chats and plugins go in `claude_chat_ids` and `plugin_ids`.

Now suppose the member had more than 50 still-shared resources. The four ID lists hold at most the first 50 resources between them, so `resource_count` can be larger than the number of IDs listed, and `truncated` is true. The flag is also true when the counts stopped at their fixed limit, which both counts share, so with `truncated` true each count is read as a lower bound.